Only the outer sandbox's rules count when Anthropic Sandbox Runtime (srt) is started from within any other srt sandbox on macOS. In that case macOS refuses a second sandbox profile and `SANDBOX_RUNTIME` is set, and the wrapped command executes under the sandbox that was already there. The srt README states this behaviour in its entry for the `default` option, the key that takes `"deny"` or `"allow"`.